# What the subpoena-triage skill does, and why

The Litigation Counsel plugin (`litigation-legal`) in Anthropic's GitHub repository anthropics/claude-for-legal includes a skill called subpoena-triage, invoked as `/subpoena-triage`. It handles a subpoena that has been served on the company. The skill classifies the subpoena, analyzes its scope, burden and privilege issues, cross-checks it against the portfolio of matters, and produces three things: an objections framework, a compliance plan and a deadline calendar.

The skill opens from the observation that "Subpoenas arrive with deadlines," and it names four ways a response goes wrong:

- **Missing the deadline.**
- **Over-producing**, which can waive privilege or leave the company carrying a burden it should have objected to.
- **Under-producing**, which exposes the company to contempt.
- **Missing the window for a motion to quash.**

Two of these pull in opposite directions, since handing over too much and handing over too little each carry a penalty. The other two are matters of timing.

The rules that govern timing and scope are not uniform. According to the skill, subpoena practice varies materially between federal practice under FRCP 45 and the state equivalents, and from one state to another. Local rules, court-specific standing orders and the type of subpoena (trial, deposition or document production) matter as well. Each of these variables changes objection deadlines, place-of-compliance limits, privilege-log requirements and cost-shifting.

For that reason the skill treats every rule it outputs as a "starting-point heuristic." Whether the rule is current, and which local variant applies, must be confirmed before it is asserted in writing. The plugin's README sets the same frame for all of the plugin's work: every output is a draft for attorney review and not a legal conclusion.